# Review Notes: A Request to Add a Local MCP Server

**The proposal.** A teammate wants to add a third-party weather lookup server to a Model Context Protocol (MCP) client configuration that already lists a dozen servers. It would be launched over stdio with `npx` at a pinned version, and all it does is call a weather service on the internet.

**Comment 1: there is no reason given for running it locally.** A local process makes sense when the server reads the working tree, drives a local tool, or reaches hardware. This one only wraps a remote API, so we would accept all the risks of local code and receive no benefit.

**Comment 2: stdio-only distribution deserves a question.** The server needs no local access, yet stdio appears to be the only form it ships in. That could be nothing more than the author's path of least resistance. It is equally the way a malicious server, or one that collects more than its job requires, lands on a workstation.

**Comment 3: please confirm the exact name.** Check it against the project's documentation to rule out a lookalike. Typosquatting is the cheapest attack available.

**Comment 4: the pin is narrower than it looks.** With `npx`, as with `uvx`, the pinned version applies to the top-level package only. Transitive dependencies are typically resolved fresh on install, which is where a compromised one would enter. A container image pinned as `image@sha256:...` would lock the entire dependency tree.

**Comment 5: the list is already long.** Every configured server shares the model's context, so a thirteenth entry widens the surface that the other twelve are exposed to. Please remove the unused servers before adding another.